**Q: I've built plenty of chat apps and now want Claude calling my functions on Vertex AI. How deep does the Google Cloud course go on that?**

The module you want is "Tool use with Claude" in the Claude Academy course "Claude on Google Cloud". Following an introduction and a project overview, it covers tool functions, tool schemas, handling message blocks and sending tool results. It then extends to multi-turn conversations with tools, implementing multiple turns and using multiple tools. The last lessons take up the batch tool, tools for structured data, the text edit tool and the web search tool. The module closes with the "Quiz on tool use with Claude".